**Troubleshooting: unsure whether a Claude model is available in your location on AWS**

*Symptom.* You want to use a specific Claude model through AWS, but you do not know whether it is offered where you intend to run it.

*First step.* Identify how you access Claude. The place to check depends on whether you use Amazon Bedrock or Claude via AWS AI Factories.

*If you use Amazon Bedrock.* Go to the Amazon Bedrock user guide. It lists the Claude models available by AWS Region, so you can compare the Region you plan to use with the model you want. Treat that guide as the reference for regional questions about Claude on Bedrock, and check it for each Region your deployment touches.

*If you use Claude via AWS AI Factories and want a Claude Fable model.* Contact your Anthropic account team. Fable access on AWS AI Factories depends on geography, and the account team can tell you what applies to your location.

*A mistake to avoid.* Do not assume that Claude Fable access through AWS AI Factories is the same everywhere. If colleagues in another geography already use a Fable model this way, their access does not confirm yours, because access varies by geography. Raise the question with your Anthropic account team before you plan around that model. For workloads on Amazon Bedrock, return to the Amazon Bedrock user guide and confirm the model against your AWS Region.